Sofia builds a weekly capacity report for managers at a furniture retailer. Strings of random characters mean nothing to them, so she wants a readable label for each model family.

The Anthropic Terraform provider (public beta) supplies one through its `anthropic_workspace_rate_limits` data source. Besides `id`, `items.group.model_group` has a `display_name` String, the human-readable name of the model group, for example `Claude Sonnet 4.x`. The name is for display only and may change. Sofia therefore prints it in the report but keys her data on `id`, the opaque group identifier that never changes.

```hcl
data "anthropic_workspace_rate_limits" "retail" {
  workspace_id = var.workspace_id
  group_type   = "model_group"
}

output "labels" {
  value = [
    for i in data.anthropic_workspace_rate_limits.retail.items : {
      id   = i.group.model_group.id
      name = i.group.model_group.display_name
    }
  ]
}
```